# Questions and Answers: Where Claude Usage Concentrates

These answers come from Anthropic's 2025 Economic Index, a study of over 3.5 million anonymized Claude conversations, as presented in the 2026 State of AI Agents Report.

**What kind of work accounted for the most API traffic?**
The Index mapped 44% of Claude's API traffic to computer and mathematical tasks. The report's survey reflected this, finding nearly all organizations adopting coding agents, followed by comparably quantitative work such as financial planning and supply chain optimization.

**Why do some tasks attract adoption while others do not?**
The report says deployment succeeds when three things hold: strong model capabilities, low deployment barriers and quick employee adoption. Adoption stays minimal for tasks that require regulatory approval, dispersed tacit knowledge or capabilities AI can't handle.

**Did businesses and consumers use Claude in the same way?**
They did not. Automation patterns, in which a complete task is handed to AI instead of being worked on with a collaborative assistant, showed up in 77% of business API usage. Consumer usage stood at around 50%.

**Did usage look the same everywhere?**
It varied with the level of adoption. Lower-adoption countries put over 50% of their usage into coding alone. High-adoption regions applied AI more diversely, across education, science and business operations.

**What does that geographic pattern mean for a single organization?**
According to the report, organizations tend to diversify beyond their initial use cases as their AI adoption matures, and it calls this something worth planning for.